A leftover store directory under `/mnt/memory/` is what a self-hosted Claude Managed Agents (beta) worker can leave behind when it is killed before teardown. On a long-lived host, remove that directory before the next session that attaches the same memory store. A sandbox that serves a single session and is then discarded needs no cleanup. In both setups, memory edits that had not synced are lost.